**Funny thing: I forgot the S3 Inventory config on our EFS bucket and Test setup still passed. Is it optional, then?**

No, the test just never looks at it. On a bucket you build yourself for Enterprise Frontier Safeguards (EFS, in beta) customer-owned storage, **Test setup** skips the S3 Inventory configurations. You still have to copy them from the CloudFormation template that the Claude Console's **Connect storage** dialog provides.

The bucket policy has a similar gap. **Test setup** examines only the two statements that refuse other setups' roles, so a difference elsewhere in the policy goes unnoticed. Add the missing Inventory configurations, then compare them and the full bucket policy with the template yourself.